A Lead, in SEP-2149 (MCP Group Governance and Charter Template), is the person who runs a Model Context Protocol (MCP) Working Group or Interest Group. Interest Groups call the role Facilitator. This process proposal, created 2025-01-15 and now Final, gives every Lead three meeting duties. The Lead schedules regular meetings and facilitates them, sets agendas in collaboration with participants and publishes them in advance, and makes sure that meeting notes are published within 48 hours.